Three choices exist in the Claude Console for a workspace that should no longer use your bucket under the Enterprise Frontier Safeguards (EFS) beta: a different bucket, the **Anthropic managed** card, or the **Legacy ZDR** (Legacy Zero Data Retention) card where it appears. Picking a different bucket under **Sealed Safety Data storage** calls for a conversation with your Anthropic account team beforehand. A second setting, **Safety Case and Transcript storage**, may still point to the bucket and then needs changing before you save. All of this is on the workspace's **Data retention** page, https://platform.claude.com/data-controls/retention.